A project manager at a translation agency wants a timeline of agent sessions that starts with the earliest one. The developer helping her notices that the list arrives with the most recent first, and he begins writing code to reverse it. He can skip that. In the beta Claude API, List Sessions for Managed Agents on Amazon Bedrock sorts by `created_at`, the time each session was created, and the `order` query parameter sets the direction. It takes two values, `asc` and `desc`. The default is `desc`, meaning newest first. For the oldest-first timeline he sends:

```
GET /anthropic/v1/sessions?order=asc
```

The sort key is creation time in both directions, so the order does not reflect `updated_at`, the time a session was last updated.